**Q: What goes into a shell call in the Managed Agents `agent_toolset_20260401` toolset?**

The `bash` tool of that toolset, part of Anthropic's beta Managed Agents API, takes three input fields: `command` (a string), `restart` (a boolean) and `timeout_ms` (a number). All three are optional in the payload type, `BetaManagedAgentsAgentToolset20260401BashInput`.

A normal invocation supplies `command`, the shell command to execute:

```json
{"command": "ls"}
```

Although `command` is marked optional, it is omitted only when `restart` is true, which restarts the persistent bash session instead of running a command. The third field, `timeout_ms`, sets a timeout in milliseconds for the call.